**Memory stores and workers: two entries to read before self-hosting**

Teams that intend to host their own agent sandbox have two topics to check first, memory stores and workers, because each appears among the unsupported-feature entries for the Anthropic managed Google Cloud offering. Self-hosting is offered there as a beta option, and so is the alternative, a cloud sandbox. Sessions are supported as well. The product in question is Claude Managed Agents, used through Claude Models on Google Cloud (Anthropic managed), which is Anthropic's Claude API reached by way of a Google Cloud project.